**I keep opening `claude.ai/admin-settings/usage/claude-tag` and landing on my own settings instead. Is the link broken?**

The link may be fine, because not every organization sees the Claude Tag usage page, which is where the monthly spend limit is set. Three cases are redirected to personal usage settings:

- a trial organization that hasn't enabled usage billing
- a single-seat Team plan
- an admin whose role can't view billing

An organization with a hybrid desktop deployment is redirected to personal settings. Separately, the page is not available to an organization that bills through a reseller, since its usage is funded through the reseller.